**Q: Large MCP result, `structuredContent` missing from `tool_use_result`. Bug? TypeScript Agent SDK.**

Probably not. Version 0.3.287 of the Claude Agent SDK for TypeScript changed `tool_use_result` for MCP tools: when `structuredContent` runs over 1,048,576 JSON characters, it is left off and `structuredContentOmitted: true` is set. Check that flag to tell an oversized payload from a tool that returned no structured content.

Two kinds of tool were excepted from that cap: SDK-server tools and MCP Apps tools. MCP Apps tools later got a limit of their own. Version 0.3.295 left off their `structuredContent` or `_meta` when it is over 8,388,608 JSON characters.